To propose an agenda item or join an async vote in a working group or interest group of the Model Context Protocol (MCP) project, a person needs to be an active contributor to its discussions, the level called Participant. Reading along, attending meetings and joining discussion in a limited way is open to anyone at the Observer level. Counting toward quorum, which applies in working groups only, belongs to sustained contributors with demonstrated expertise, known as WG Members. Setting the agenda, facilitating and escalating fall to the group's operational leadership, the Lead or Facilitator level. These four make up the groups' participation levels.